Under 10 minutes of reading is the target for the entire weekly prep briefing, and Claude is also told to keep each meeting's section "tight and scannable." The required structure is one document laid out this way:

```
4. Compile into a single weekly briefing: week overview + per-meeting sections sorted by date.
```

Both the reading-time target and the layout are set by weekly-brief, a command in the Common Room plugin, a partner-built plugin in Anthropic's knowledge-work-plugins GitHub repository.